**A moving company sorts its workloads**

Four jobs at a moving company are headed to Claude Sonnet 5.5: a live quote chat, an agent that closes clearly written bug tickets, an agent for long refactors, and a batch job drafting crew briefings. The developer had planned one shared setting for all four.

Effort, the main control over how much the model thinks, has a different starting point for each kind of work:

- Quote chat: `medium` or `low`, because higher effort means a longer wait before the reply starts.
- Well-specified agentic coding or multistep tool use: `medium`.
- Harder or longer agentic tasks: `high`.
- Briefings, which are neither agentic nor latency-sensitive: `high`, the Claude API default.

These levels are places to begin. If the quote chat's answers fall short at `low`, for instance, the developer raises its effort.